Reading 3 files can take 3 tool calls issued together, and read-only commands such as `ls` or `list_dir` can all be requested at once. When default prompting doesn't produce enough of this parallel tool use on Claude 4 and later models, the recommended step is a stronger system prompt. It spells out those examples and tells Claude to err toward parallel calls. The text is enclosed in `<use_parallel_tool_calls>` tags:

```text
<use_parallel_tool_calls>
For maximum efficiency, whenever you perform multiple independent operations, invoke all relevant tools simultaneously rather than sequentially. Prioritize calling tools in parallel whenever possible. For example, when reading 3 files, run 3 tool calls in parallel to read all 3 files into context at the same time. When running multiple read-only commands like `ls` or `list_dir`, always run all of the commands in parallel. Err on the side of maximizing parallel tool calls rather than running too many tools sequentially.
</use_parallel_tool_calls>
```